**An MCP server's tools work but its prompts are missing**

Prompts that an MCP server exposes normally show up as commands when you type `/` in Claude Code. If a server's tools run fine while its prompts are absent from that list, check what the server is called in your MCP configuration. One name is set aside for skills synced from claude.ai, and giving the server a different name makes its prompts appear. The reserved name is `anthropic-skills`.